An on-call lead named Hana notices that engineers woken by an alert lose minutes finding the right repository and deciding what to ask Claude Code. She wants the alert, the runbook and the build failure message each to offer a ready starting point.

Claude Code deep links do this. A deep link is a `claude-cli://` URL, and a click opens Claude Code in the right repository with the right prompt. Hana can put one in an incident runbook step with a diagnostic prompt, in a monitoring alert or dashboard for a specific metric, or in a CI failure notification that pre-fills the failing job's name:

```text
claude-cli://open?repo=acme/payments&q=The%20integration-tests%20job%20failed.
```

Before rolling this out, she checks each tool, because the platform that displays the link must allow custom URL schemes.